**The `modelcontextprotocol.io/related-task` metadata key (SEP-1686)**

`modelcontextprotocol.io/related-task` is the `_meta` key that SEP-1686, a Model Context Protocol (MCP) proposal created 2025-10-20, uses to associate messages with a task. An elicitation sent during task execution is one example of such a message. The key works the same way regardless of the underlying request type, and its value carries the task ID:

```json
{
  "modelcontextprotocol.io/related-task": {
    "taskId": "786512e2-9e0d-44bd-8f29-789f320fe840"
  }
}
```

SEP-1686 is a historical record of the experimental tasks feature in the `2025-11-25` specification.